**Getting spent Claude usage back**

From time to time, people on eligible Claude plans receive an offer that restores usage they have already spent. The offer appears only occasionally and only on plans that qualify. Anthropic calls it a limit reset. How much usage returns, and which limit is affected, is determined by its kind, so it helps to check whether the one shown is a five-hour reset, a weekly reset, or a Fable limit reset.